Twenty-four hours from creation is the window for using a Claude data export's download link, and the link may allow only a single use. Downloading the file as soon as the email arrives avoids both limits. Missing the window is recoverable in the usual case: running the export again from Settings > Privacy produces a fresh link. That remedy is unavailable when the link was sent because a personal Claude account closed.